Two receptionists at a property office share one computer, and both have used Claude for Outlook on it. One of them is working in Word and decides to log out of the Claude add-in there, assuming that email is unaffected.

It may well be affected. Logging out of the Claude Office add-in deletes saved Claude for Outlook conversations, the writing style, and what Claude has learned about the user's writing. The deletion covers every account that has used Claude on the device, so her colleague's data goes too. It happens whether the log-out is done in Outlook or in another Office app that shares its storage.

After she selects More options, then Logout, the add-in asks her to confirm. Deleted data can't be recovered, so that prompt is her moment to stop and check with her colleague.